The Claude Team plan for scientists is Anthropic's discounted offer of Claude Team for research groups. Eligibility to apply is limited to principal investigators (PIs), or people in an equivalent role, at accredited universities and nonprofit research institutes. Their work must fall in the natural sciences, mathematics, computer science, engineering or a related field. Anthropic directs for-profit companies, contract research organizations and industry R&D teams to its Team and Enterprise plans instead.